**`/doctor` in Claude Code**

`/doctor` became a full setup checkup in Claude Code 2.1.205 (July 8, 2026), able both to diagnose issues and to fix them. That version also made `/checkup` an alias for it. The next day, version 2.1.206 (July 9, 2026) added a check to `/doctor` that proposes trimming checked-in `CLAUDE.md` files by cutting content Claude could derive from the codebase.